**Which HubSpot Sales workflow fits the task? A decision guide**

The HubSpot Sales plugin for Claude covers seven HubSpot sales workflows, which its marketplace listing names as contact import, call prep, daily brief, follow-up drafting, call logging, contact lookup, and pipeline overview. The task at hand points to the workflow to use.

- **A call is about to start and background is needed.** Call prep applies. It readies the user for any call with full context from the CRM, the customer relationship management records kept in HubSpot.
- **A call has just ended.** Call logging applies. The user gives Claude an account of what happened, and that description is how the call gets logged and the records get updated.
- **A prospect is owed a message.** Follow-up drafting applies. The drafts are personalised and rest on deal history.
- **Some deals may have stopped moving.** Pipeline overview applies, since reviewing the pipeline surfaces stalling deals.
- **A particular person's record has to be found.** Contact lookup is the matching workflow.
- **New people need to be added to HubSpot.** Contact import handles this.
- **The day needs a starting point.** The daily brief is the one to request.

One point holds whichever workflow is chosen. According to the plugin's listing, everything writes back to HubSpot. A user who logs a call or updates a record from Claude should therefore expect that change to be written to HubSpot.